Devon packages a Claude Code plugin for a mobile app team. One command depends on a file that ships with the plugin, and he wants it to confirm the file is really there instead of failing partway through a build.

For this, the command-development skill in the plugin-dev plugin (anthropics/claude-plugins-official) gives the resource validation pattern, which verifies that a required plugin file exists. It runs a shell test through bash execution, the `!` plus backticks syntax:

```markdown
Check exists: !`test -f ${CLAUDE_PLUGIN_ROOT}/path/file && echo "YES" || echo "NO"`
```

`${CLAUDE_PLUGIN_ROOT}` stands for the plugin's location, so `path/file` is written relative to it. The output is "YES" when the file is found and "NO" otherwise. The skill's `build-env.md` example applies the same idea to `${CLAUDE_PLUGIN_ROOT}/config/$1.json`, and explains which validation failed when a check does not pass.